Anthropic's automated safety monitoring runs on every Claude Platform workspace that has Anthropic-managed storage or Enterprise Frontier Safeguards, and it looks for misuse in prompts and responses. Workspaces on Legacy Zero Data Retention (ZDR) are excluded. No person sees the content during this fully automated check, and the check generates no `anthropic_access` event, the Access Transparency record of someone at Anthropic viewing data.